**Q: How many tools does Pine Labs Payments Assistant come with? I've seen the ones for orders and settlements and wondered what else is there.**

The Claude marketplace listing for Pine Labs Payments Assistant shows 13 tools in total. Nine of them concern payments data, such as `get_order_details` and `get_settlement`. The other four are:

- `detect_stack`
- `integrate_pinelabs_checkout`
- `get_api_documentation`
- `list_plural_apis`

Alongside its data lookups, the plugin offers help for developers integrating Pine Labs. It can detect a project's stack from its dependency files, generate Pine Labs checkout integration code for the developer to review before applying, and pull the right API reference from the live OpenAPI specs.